**Decision guide: choosing a Zoom Auto Dialer endpoint by the IDs in hand**

The Zoom Auto Dialer API manages call lists and prospects, the entries held in a call list. The Auto Dialer reference in the Zoom plugin for Claude lists each endpoint with an operation ID, the name that identifies one method on one path. The IDs that a developer already holds narrow the choice.

**With no ID,** work at `/dialer/call-lists`. A GET there lists call lists (`ListCallLists`), and a POST creates one (`CreateCallList`).

**With a `callListId`, when the list itself is the target,** use `/dialer/call-lists/{callListId}`. GET retrieves the list (`GetCallListbyID`), PATCH updates it (`UpdateCallList`) and DELETE removes it (`DeleteCallList`).

**With a `callListId`, when its prospects are the target,** use `/dialer/call-lists/{callListId}/prospects`. Choose GET to list every prospect in the call list (`ListAllProspectsInCallList`), POST to create a single prospect (`CreateProspect`), or PATCH to update prospects in batch (`UpdateProspects`).

**With only a `prospectId`,** the available operation is retrieval. `GET /dialer/prospects/{prospectId}` (`GetProspectbyID`) has no call list ID in its path.

**With both a `callListId` and a `prospectId`,** a single prospect can be changed or removed:

```
PATCH  /dialer/call-lists/{callListId}/prospects/{prospectId}
DELETE /dialer/call-lists/{callListId}/prospects/{prospectId}
```

The PATCH request is `UpdateProspect` and the DELETE request is `DeleteProspect`. Code that will update or delete an individual prospect therefore needs the ID of the call list as well as the ID of the prospect.